**Q: Our MCP server is reached through the company identity provider rather than the ordinary OAuth flow. Can the MCP Inspector connect that way, and can it authenticate with a private key?**

Yes to both. Setting `oauth.enterpriseManaged` to `true` in the server's catalog entry makes the Inspector connect through the enterprise IdP (identity provider), a mode known as EMA, instead of standard OAuth.

Two further fields apply only to enterprise-managed entries. `oauth.clientPrivateKey` takes a PKCS#8 PEM or a private JWK, used for `private_key_jwt` client authentication at the resource authorization server, and it is kept in the secret store. `oauth.expectedIssuer` pins the resource authorization server that the client credentials belong to.